**Q: I run a third-party (3P) deployment of Claude Desktop, and I heard every SSH host had to be on Claude Code 2.1.358 the day v20.3155.1 shipped. No slack at all?**

There was temporary slack, depending on how Claude Code reached the host. Claude Desktop v20.3155.1 (2026-12-24) let SSH hosts in 3P deployments run behind 2.1.358 until an update in January:

- Through your organization's own launcher, Claude Code 2.1.345 or later still worked.
- In the folder for `sshHostProgramsPreinstalled`, Claude Code 2.1.347 or later still worked.
- Your own mirror got no allowance and needed 2.1.358.

So an organization with a launcher and hosts on 2.1.345 could keep working for a while, but one that served Claude Code from a mirror had to add 2.1.358.